**US-only inference is chosen request by request**

Each call to Claude Models on Google Cloud (Anthropic managed) that should run inference only in the US has to say so itself. Changing the client's location through `ANTHROPIC_GOOGLE_CLOUD_LOCATION` or `--google-cloud-location` is the wrong tool, since location and inference placement are separate and location should remain `global`. The setting to add on every such request is `inference_geo: "us"`.